**A repeated expiry warning in the self-hosted Managed Agents server log**

One warning per request, appearing during a key's final 30 days, is how the self-hosted Claude Managed Agents server on Kubernetes reports an aging credential. The line opens with this text:

```
environment key is within 30 days of expiry
```

The credential behind the message is an environment key, whose total life is 365 days. A second item needs its own renewal date on your calendar: the certificate of the dispatcher (the component that polls for work and assigns sandbox pods), which runs out after 825 days. Both have to be renewed while they are still valid.